The 1-hour duration in Claude prompt caching stops paying off, on any model, once gaps longer than an hour become common. "Common" has a working definition: about 60% or more of the pauses that exceed 5 minutes also run past an hour. A gap of that length expires the cached prefix under both durations, so the next request has to write it again, and the 1-hour setting does so at 2x the input price where the 5-minute setting pays 1.25x. With that pause profile, use the 5-minute default.